**Giving each session credentials tied to the person who created it**

Short-lived credentials scoped to a session's creator are set up by a wrapper script, the executable a Claude Code self-hosted runner starts in place of Claude Code. Self-hosted environments are in public beta on Team and Enterprise plans. The script obtains the creator's stable Anthropic user ID, has its own helper exchange it for credentials such as AWS ones, and finishes with `exec "$CLAUDE_RUNNER_CLAUDE_BIN" "$@"`. A failure in the lookup or the exchange ends it with exit code 1. The ID comes from `decode-token`, which needs a directly registered runner if a self-hosted Agent Proxy is in use:

```bash
"$CLAUDE_RUNNER_CLAUDE_BIN" self-hosted-runner decode-token \
 | jq -re '.act.sub // "" | select(startswith("user:"))'
```